**Maximum events per request: 50**

Fifty events is the most that one request can send in self-hosted Claude Managed Agents 0.20.0. A larger batch gets a `400` error. This is one of the cases where a request that succeeded on 0.18.0 now fails, so update clients that group events before you upgrade. Have them split anything bigger across several requests of 50 events or fewer.